**My coding agent switched to a git worktree. I told Claude the working directory back in turn one. Do I update that line?**

Leave turn one untouched. On Claude API models with preserved thinking, Claude Fable 5.2 among them, editing an earlier turn invalidates every `thinking` block that follows it. Append a new message that contains only the change and says what it replaced:

```json
{"role": "system", "content": "Primary working directory: /repo/worktrees/x (was /repo)"}
```

Place it after a user message. There is no need to repeat the other session facts you announced, such as the date or the environment; send a delta only for the value that moved.